**IP allowlisting for Claude Managed Agents**

IP allowlisting, which is in beta, makes covered endpoints reject requests from unlisted addresses. The covered endpoints include those for agents, sessions and vaults in Claude Managed Agents (beta). On the covered Managed Agents endpoints, the rejection applies to requests made with an API key and to requests made with a Workload Identity Federation access token. The feature suits organizations whose requests come from fixed public IP addresses they control. For Managed Agents, it works only on the first-party Claude API.